**Log on as a service right for Cowork**

**Log on as a service** is a Windows right that matters for Cowork, the agentic workspace in Claude Desktop, when a security baseline manages that right through Group Policy or MDM. In that case, include the built-in `NT VIRTUAL MACHINE\Virtual Machines` group (SID `S-1-5-83-0`) in the right, and keep the group out of **Deny log on as a service**. This keeps Windows security policy from blocking the Cowork workspace on devices running Claude Desktop for Claude for Government.